A brand manager has hundreds of survey replies in her inbox, a busy chat channel of customer mentions, and a set of social graphics due. She cannot read it all and design as well.

The feedback and marketing sample tasks on Anthropic's Claude product overview page, shown on "Opus High," cover both jobs. In one demo, Claude reads 214 replies in a Gmail label and 183 mentions in the #brand-mentions Slack channel, groups the feedback into themes with counts, and writes a readout in Microsoft Word with priorities first. A similar demo draws on Slack and Gmail to write a customer feedback digest in Word.

For the graphics, Claude opens Brand-guidelines.pdf in Google Drive and reads it before designing anything. It then delivers one proof sheet of three 4:5 posts: a stat, a headline and a trend.